A controlled document, in the Claude for Manufacturing artifact style guide (`shared/artifact-style.md`), is an NCR (nonconformance report), an 8D, a quote, a supplier RFQ package or a trade study memo. Each has a plant-specific or customer-specific shape, captured during the plugin's `onboarding` skill. The guide says never to restyle such a document into the house look, the plugin's shared visual system for HTML pages.